Should Claude be told where a file was saved? A materials lab faces that question: its agent pulls spectrum files from an instrument vendor's web dashboard, and the executor always knows the folder on disk.

The answer under the browser use tool (`browser_toolset_20260801`) depends on what else runs beside the browser. A finished transfer is reported as a `download_completed` entry in the `state_changes` of the result's `browser_state` block, and its `path` field is optional. Send `path` only when another tool in that same environment, for example the bash tool or the `file_upload` member, can read the file at that location.

If nothing can open it there, leave the field out:

```json
{ "type": "download_completed", "download_id": "dl-1", "url": "https://example.com/spectrum.csv" }
```

The `download_id` your application assigned is then the only identifier this download has.